Processes, rather than tooling, are the hard part when agentic coding becomes the default for a whole organization instead of something individual engineers pick up on their own. That is the starting claim of a Code with Claude session by Fiona Fung, Leader for Engineering and Product for Claude Code and Cowork, whose session description puts it as "the tool isn't the hard part…your processes are." The session is "Running an AI-native engineering org."